**Incident review: a report generator that appeared to hang (Anthropic Python SDK)**

*What happened.* A nightly Python job that calls the Claude API through the `anthropic` package went quiet during one request. The on-call engineer watched it for several minutes, assumed a deadlock and killed the process.

*What we found.* The job created its client as `anthropic.Anthropic()` with no timeout setting. In that state the SDK allows a request 10 minutes before timing out, so the process was still inside its normal waiting period when it was stopped. Had the limit been reached, the error would have been `anthropic.APITimeoutError`. Timeouts also fall under the retry setting, `max_retries`, which is 2 by default, so the SDK would have sent the request again rather than giving up at the first timeout.

*Related behavior we had overlooked.* Besides timeouts, the SDK retries these failures without any code from us:

- connection errors
- HTTP 408, 409 and 429
- every status code from 500 upward

Between attempts it uses exponential backoff, meaning that the wait grows with each retry. Part of any silence in our logs could therefore be the SDK pausing before its next try.

*Changes made.* A float passed as `timeout` is read as seconds, so the client now stops waiting after 20 seconds, and the job reports the exception:

```python
import anthropic

client = anthropic.Anthropic(timeout=20.0)

try:
    response = client.messages.create(
        model="claude-opus-5-6",
        max_tokens=1024,
        messages=[{"role": "user", "content": "Hello"}],
    )
except anthropic.APITimeoutError:
    print("Claude API request timed out")
```

*Considered and rejected.* One engineer proposed `max_retries=0`, which disables automatic retries altogether. We kept the default of 2 because we want a 429 or a 500-level response to be retried. If the count needs to change later, it can be set on the client or for a single call with `with_options()`.